**Tool results have to be strings, right?**

*I've been stringifying everything I send back to Claude, and I return a dummy "ok" when my tool has no output.*

A string works, but it isn't the only choice. In the Claude API, the `content` of a `tool_result` block may also be a list of content blocks of type `text`, `image`, `document` or `search_result`. Results for computer use and browser use toolset members accept a narrower set. The dummy value isn't required either, because `content` is optional. An empty result needs only `type` and `tool_use_id`:

```json
{
  "role": "user",
  "content": [
    {
      "type": "tool_result",
      "tool_use_id": "toolu_01A09q90qw90lq917835lq9"
    }
  ]
}
```